**An agent message is a list of blocks, not a string (Managed Agents, Rust)**

Developers forwarding an agent's reply to a chat window sometimes look for one string holding the whole message. A Claude Managed Agents (beta) stream delivers the message in pieces instead. On the `AgentMessage` event, the Rust SDK provides `content`, a list to loop over. For each item, test whether it is the `Text` variant and, if so, take its `text` field, which holds the words to display. The items have the type `BetaManagedAgentsAgentMessageContentBlock`, found in `anthropic::types::beta::sessions::events`.